**Gateway 400 naming `strict` or `defer_loading`**

*Q: Why would a request from Claude Code be rejected over a tool field named `defer_loading`? We never edit tool definitions in our gateway.*

Look at the headers instead of the body. Fields like `strict` and `defer_loading` are beta additions to the tool schema, and Claude Code sends tool-related beta headers alongside them. When a gateway lets the body through but loses the matching header, the result is a `400` that names the tool schema field it doesn't recognize. Either forward the header and the fields together, or switch the experimental betas off in Claude Code:

```bash
export CLAUDE_CODE_DISABLE_EXPERIMENTAL_BETAS=1
```